A containment plan that only slows an attacker down, by requiring a lot of requests or the bypassing of several rate limits, should be assumed to fail, Anthropic says. Teams apply this reasoning when they identify an agent's effective blast radius, the possible damage from a compromise, after setting its approved and prohibited actions, escalation triggers and scope limits. Unacceptable remaining risk means tightening those settings. The "Zero Trust for AI Agents" guide calls this the "impossible vs. tedious" test.